**Background commands at the end of a `-p` run in Claude Code**

*Q: Scripting Claude Code with `-p`. What happens to background commands after the result comes back?*

The `-p` flag runs Claude Code in non-interactive mode, and there the outcome depends on where the command came from.

For a background command that the main conversation started, Claude Code can wait for it after delivering the result.

Commands started by a background subagent are treated differently: when the `-p` run exits, Claude Code stops them. If your script depends on a process that a background subagent launched, expect that process to be shut down as the run ends.